Running results, meaning `tool_result` blocks with `status: "running"`, don't change how a turn's results are grouped on the Claude Messages API. If one response from Claude holds several tool calls and you make one of them async by answering it with a running result, you answer the response's other calls in the same message, as with ordinary tool use. Only the slow call's output arrives later, in another `tool_result` block for that call. Async tools need Claude Opus 4.8 or a newer model, the wait tool (`wait_20261101`) in `tools`, and a custom tool for the async call.